**Strict and flexible parameters in TestDino's session tools**

TestDino's tools for exploratory testing sessions are `list_sessions`, `get_session`, `create_session` and `update_session`. The testdino-sessions skill in the TestDino plugin calls out five of their parameters, and these differ in how much freedom they give the caller. Three take a value in either of two forms, while two require one particular format.

| Parameter | What it accepts | Note |
|---|---|---|
| `sessionId` | An internal ID or a counter-style ID | `SES-12` is a counter-style ID |
| `assigneeUserId` | A user ID or an email address | The name mentions only an ID, but an email works too |
| `state` | The display form or the canonical form | The skill says canonical lowercase values are safest |
| `tags` | A JSON array | Required format for create and update operations |
| `linkedIssues` | A JSON array | Required format for create and update operations |

For `sessionId` and `assigneeUserId`, the skill states no preference between the two forms. A caller who has `SES-12` can pass it as the session's identifier, and a caller who has a colleague's email address can pass that as the assignee.

The `state` parameter is also flexible, but here the skill does take a side. Both forms are accepted, and the canonical lowercase value is the one it describes as safest.

With `tags` and `linkedIssues`, no alternative format is offered. Whenever a session is created with `create_session` or changed with `update_session`, these two values must be sent as JSON arrays.